A logistics company is invoiced through Anthropic sales for its Claude API usage, and it also has a Claude Team plan. Fatima, the finance lead, notices that a route-planning project will consume more than the monthly API allowance that comes with the plan. She asks whether she has to buy a top-up in advance to cover the difference.

Claude Max, Ultra and Team plans include monthly credits for the Claude API, claimed by linking a Claude Console organization to the plan. When the organization is invoiced through Anthropic sales, usage beyond those credits is billed as usual. For Fatima's company, the monthly credits are applied to the usage they cover, and the rest of the project's usage is billed under the existing invoicing arrangement. The monthly credits can't be used in Claude Code or the Claude apps.